A developer of a gardening advice app notices that Claude keeps track of earlier turns although each request sends only the latest message. He considers dropping his chat history table and treating the server's copy as the archive.

That copy belongs to Message Threads, a Claude Messages API beta enabled by the `thread` field and the `message-threads-2026-08-12` header. It is temporary by design. The API holds a thread in memory, encrypted under a server-managed key, and never writes it to durable storage. It deletes the thread no more than 1 hour after its last use. The usable window is shorter: a thread expires 5 minutes after its last request.

No API exists to list, read or delete a message thread, so past chats can't be fetched from it. He should keep the history table, which also supplies the full conversation for a new create request after a `thread_not_found` 404.